**Retiring an environment that routines depend on**

Grace, a platform administrator, is cleaning up old infrastructure and plans to delete a self-hosted environment used by Claude Code cloud sessions. Several teams still have routines tied to it. The last time she did this, the routines stayed on, their runs failed, and colleagues asked her what had broken.

Claude Code 2.1.299 (October 14, 2026) changed this behavior for cloud sessions. Deleting a self-hosted environment now turns off its routines right away, with the reason shown on each routine, instead of leaving their runs to fail.

When Grace deletes the environment, its routines are switched off at that moment, and a colleague who looks at one sees why. Because the effect is immediate, she should check with the routines' owners before deleting an environment that they still need.